A skill saved in `~/.claude/skills/` reaches your Claude Code projects on one machine but not Cowork or cloud sessions. If you need the same skill in Cowork, in cloud sessions and in the terminal, enable it for your claude.ai account. Cowork and cloud sessions then load it, and so does any terminal session where you are signed in with that account. These are the skills of the claude.ai account location.